**Planning an agent on Claude Fable 5.2 that depends on a tool**

An agent built on Claude Fable 5.2 can't compel a tool call through a request parameter, so the prompt has to say when the tool applies. The same holds for Claude Fable 5.1, Claude Mythos 5.2 and 5.1, Claude Opus 5.6 and 5.5, and Claude Sonnet 5.6 and 5.5. None of these accepts forced calls on the Claude Messages API. An attempt fails with a 400 error, whether it demands any provided tool (type `any`) or a named one (type `tool`). The setting to keep is `tool_choice` of type `auto`.

```json
{
  "tool_choice": { "type": "auto" }
}
```